The owner of a commercial cleaning company posts a price list for office contracts, but she suspects her recent invoices have drifted from it. She worries that two clients comparing notes will find they were quoted very differently.

Anthropic's small-business plugin has a proposal-builder skill whose pricing method covers this as its third step. After deriving a price from comparable past jobs, Claude is told to check it against the owner's rate card, her standard price list, if one exists. If the derived price is more than about 15% away from the rate card, Claude should say so and explain which price it used and why.

The method gives the reason in one line: "A silent discrepancy is how a shop ends up with two different prices in the market."